# Design Note: Rendering What Claude Produces Between Tool Calls

An agent interface built on the Claude API shows activity while tools run. The parser behind it has to know which blocks can appear around each call.

**Interleaved thinking.** This feature changes where thinking blocks appear. It does not determine whether calls can be chained, since Claude chains tool calls with or without it. It covers client tools and server tools alike. With server tools, a single response can contain thinking blocks between its calls, so the parser walks the entire content list and does not assume that thinking comes only first.

**Reasoning between calls.** On the following models, reasoning between tool calls always appears in thinking blocks:

- Claude Fable 5.2, Claude Fable 5.1, and Claude Fable 5
- Claude Mythos 5.2, Claude Mythos 5.1, Claude Mythos 5, and Claude Mythos Preview
- Claude Opus 5.6, Claude Opus 5.5, Claude Opus 5, Claude Opus 4.8, and Claude Opus 4.7
- Claude Sonnet 5.6 and Claude Sonnet 5.5

**Remarks before a call.** A comment that Claude makes ahead of a tool call has two possible homes. It can be a `text` block, or on some models it is a progress update delivered in a `thinking` block. The activity feed reads both block types, because watching `text` alone would miss remarks on those models.

**Thinking types without reasoning.** With `"between_tools"`, neither the first call nor a tool result triggers reasoning, yet progress updates come back with text, which gives the feed something to display. With `"disabled"`, there is no thinking ahead of the first call and none after a result.